**Setting agents aside, which everyday Notion AI features run on Claude?**

Anthropic's Notion case study names three. AI Writer helps users create and refine content. Autofill populates database fields automatically. Enterprise Search lets users ask about anything in their workspace and get answers drawn from their entire knowledge base and connected apps. Notion co-founder Simon Last said retrieval reaches beyond the search feature: "We've integrated our retrieval system throughout the platform, including in our writing assistance." He explained that this gives users instant access to relevant information from their whole workspace, whether they are drafting a document or asking a specific question.